**Can I treat a Claude response like a hash in Ruby and pull values out with square brackets?**

For reading fields, yes. Parameter and response objects in the Anthropic Ruby SDK inherit from `Anthropic::Internal::Type::BaseModel`, which supports `obj[:prop]` for all fields, including ones that the SDK doesn't know about. The same base class supports pattern matching, which destructures known fields.

```ruby
anthropic = Anthropic::Client.new
message = anthropic.messages.create(
  max_tokens: 1024,
  messages: [{role: "user", content: "Hello, Claude"}],
  model: Anthropic::Model::CLAUDE_OPUS_5_6
)

puts(message[:my_undocumented_property]) # placeholder for an unknown field
message => {content: content}            # a known field
```

Use brackets when the field may be unknown to the SDK, and `obj => {prop: prop}` when it's a known one.